# Worked example: a Windows developer updates to Claude Code 2.1.111

Marta used Claude Code on Windows and updated to version 2.1.111, released on April 16, 2026. Her first session differed from earlier ones in five ways.

Her project had a SessionStart hook that relied on an environment file, and the file had never taken effect. Before 2.1.111, `CLAUDE_ENV_FILE` and SessionStart hook environment files were a no-op on Windows. After the update they applied.

One of her permission rules wrote a path with `C:` while the same path sometimes appeared with `c:`. The release recognized paths that differed only in drive-letter case as one path, and it anchored rules with drive-letter paths correctly at the root.

She then looked for the PowerShell tool. On Windows it was rolling out progressively, and `CLAUDE_CODE_USE_POWERSHELL_TOOL` let her opt in or opt out. A colleague on macOS could enable the tool too, as could Linux users, provided `pwsh` was on PATH:

```
CLAUDE_CODE_USE_POWERSHELL_TOOL=1
```

Later, Claude ran this bash command without a permission prompt:

```
ls *.ts
```

That was expected, because read-only bash commands with glob patterns stopped prompting in 2.1.111, as did commands beginning with `cd <project-dir> &&`.

Finally, she pressed `Ctrl+U` in a long prompt, expecting to delete back to the start of the line, and the whole input buffer emptied. `Ctrl+Y` restored it. `Ctrl+L` had changed too, and it redrew the full screen in addition to clearing the prompt input.